**Q: I assumed the Ticket Tailor plugin for Claude can only look events up, and can't create or remove anything. Correct?**

No, the Ticket Tailor plugin's tool list in the Claude marketplace includes creation and deletion as well as lookup. For event series, four tools are listed:

- `event_series_create`
- `event_series_get`
- `event_series_by_id_get`
- `event_series_delete`

As the names indicate, two of them retrieve event series, one creates a series and one deletes a series. Separately, the list has `event_by_id_get`, whose name indicates that it fetches a single event by its ID. All of these belong to the toolset that the plugin gives event organisers for working with a Ticket Tailor box office account.